**Q: I removed someone as tenant admin in Claude for Government. She was never placed in an organization. Now she says she can't get a sign-in link by email anymore. How does she get in?**

She signs in with single sign-on. Claude for Government release 2026.09.15.1 changed what removing a tenant admin does for someone who is not yet in an organization. After removal, that person can no longer request an emailed sign-in link. At their next single sign-on, the sign-in routing rules place them, like any other member. So the missing email link is expected in her case, and where she lands is decided by your tenant's sign-in routing rules when she next comes in through single sign-on.